Setting up a Claude for Government tenant does not have to happen in one sitting. Whatever a tenant administrator changes in a step of the tenant setup wizard is a change to the very settings found on the corresponding page of the full admin portal, and this holds for every step. To step out of the wizard partway through, at whichever step they have reached, the administrator uses **Continue later**.